Two situations change what may appear next to a grade when a Claude app is tuned in rounds against an eval (a hillclimb). If the app under test has read access to the flow directory that holds the page, expected answers are dropped. If the case is in the held-out test split, its judge explanation is offered only as a link, with no quotation or embedded copy. Otherwise a results page beyond `report.html` pairs each grade with the expected result and the grader's reasoning.